**Four exercises on configuring Claude's web tools, with answers**

Web search and web fetch are server-side tools in the Claude API. Dynamic filtering means that Claude runs code to filter search results before they reach its context window.

**1.** An assistant on a Claude 4.6 or later model must search and also open pages, with dynamic filtering. What is the setup?

*Answer.* Two definitions are enough, and no beta header is involved:

```json
"tools": [
  { "type": "web_search_20260318", "name": "web_search" },
  { "type": "web_fetch_20260318", "name": "web_fetch" }
]
```

**2.** A teammate adds the `code_execution` tool "so that the filtering code has somewhere to run." Is that needed?

*Answer.* It is not, since filtering activates automatically in these versions. Declare the tool only if the application has its own use for it, such as processing files, analyzing data or producing visualizations. In that case, next to web tools dated `_20260209` or later, the version must be `code_execution_20260120` or later.

**3.** Which of `web_search_20250305`, `web_search_20260209` and `web_search_20260318` filter dynamically?

*Answer.* The second and third do. The `_20260209` versions of search and fetch are the first to support it. `web_search_20250305` remains available without it.

**4.** A user types, "Get me the scoreboard page as it stands right now." The request uses `web_fetch_20260209`. What should change?

*Answer.* The user wants fresh content from a fast-changing page, and either condition justifies bypassing the fetch cache with `use_cache: false`. That setting is accepted by `web_fetch_20260309` and later, so the tool version has to move up. When neither condition holds, leave the setting out.